**How to send an end customer to the Verification Portal from Claude Platform on AWS**

These steps use the beta User Profiles API with curl. They apply to Claude Platform on AWS, where the link to the Verification Portal is an enrollment URL. On the Claude API, create an action URL for the same purpose and skip this procedure.

1. Set `USER_PROFILE_ID` to the user profile of the end customer who needs the link. Also set `AWS_REGION`, `AWS_ACCESS_KEY_ID`, `AWS_SECRET_ACCESS_KEY`, `AWS_SESSION_TOKEN` and `ANTHROPIC_AWS_WORKSPACE_ID`.

2. Send a POST request signed with AWS SigV4. The region appears in both the host name and the signing string, and the workspace ID travels in a header:

```bash
curl https://aws-external-anthropic.$AWS_REGION.api.aws/v1/user_profiles/$USER_PROFILE_ID/enrollment_url \
    -X POST \
    -H 'anthropic-version: 2026-10-21' \
    --aws-sigv4 "aws:amz:$AWS_REGION:aws-external-anthropic" \
    --user "$AWS_ACCESS_KEY_ID:$AWS_SECRET_ACCESS_KEY" \
    -H "x-amz-security-token: $AWS_SESSION_TOKEN" \
    -H "anthropic-workspace-id: $ANTHROPIC_AWS_WORKSPACE_ID"
```

3. Read the response. With status 200, the body has this form:

```json
{
  "expires_at": "2026-03-15T10:15:00Z",
  "type": "enrollment_url",
  "url": "https://platform.claude.com/user-profiles/enrollment/M3J0bGJxZ2ppMnptbnB1"
}
```

4. Send the value of `url` to the end customer.

5. Note the value of `expires_at`. It is a date-time string in RFC 3339 format, and the link is valid only until that time. The sample link above stops being valid at `2026-03-15T10:15:00Z`, so the end customer has to receive and use it before then.